**I named my test marketplace `claude-plugins-official` and it validated fine. So why does Claude Code refuse to add it?**

That name is reserved. The exact names of official Anthropic marketplaces, `claude-plugins-official` among them, pass `claude plugin validate`, so the validator gave you no hint. Claude Code enforces the reservation when you add the marketplace, and refuses with a message that starts:

```
The name '<name>' is reserved for official Anthropic marketplaces
```

Change the top-level `name` in your `.claude-plugin/marketplace.json` and add the marketplace again. Choose something other authors are unlikely to pick, since a user can't have two marketplaces with the same name. This is one of the failures you only find by adding the marketplace on your own machine, so do that before sharing it.